Requests written for Claude Opus 4.6 or Claude Opus 4.7 may carry a beta header whose purpose is access to a 1M token context. After switching the model to Claude Opus 5.6, delete it, because the new model doesn't need it. All 1M tokens of the context window are available on Claude Opus 5.6 without opting in through a header.